**First time publishing an OAuth app for Sign in with Claude. We own several domains. How many do I have to verify before I click Submit for review?**

Just one: the domain of your app's homepage. Sign in with Claude (beta) treats the homepage's domain as the app's domain, and you work it out by taking the hostname and removing a leading `www.`. For a homepage at `https://www.example.com`, the domain is `example.com`.

Set the homepage in the **Prove your domain** step of the app's checklist in the Claude Console, or on the **Appearance** tab. It must be on a domain of your own, because a hosting service's shared domain doesn't qualify. Start early, since a DNS change can take up to 48 hours to take effect.